Picture a cluster that an unknown party may have reached, running a Claude Enterprise research preview MCP tunnel whose page displays a **Beta token** or the words "Use connect tokens for this tunnel". The Owner's move is to revoke every active Tunnels API key. A possibly exposed host, Owner's account or Tunnels API key triggers the same step. To carry it out, the Owner opens the **Tunnels** page, looks under **Tunnels API**, and uses **Manage keys**.